The author of a crossword-construction assistant is tired of uploading a long back-and-forth about clues on every turn. She wants Claude Platform to hold the conversation briefly, and she assumes that anything stored so briefly counts as zero data retention (ZDR).

Message threads, a beta feature of the Claude Messages API, solve the upload problem, but her assumption is wrong. A thread keeps the conversation on the server so that later requests carry only new messages. Its contents stay in memory, are never written to durable storage, and are deleted no more than 1 hour after the thread's last use. Message threads are still not ZDR eligible.

The short lifetime also means that her app needs its own copy of the chat. When the API can no longer continue a thread, it returns a 404 with `thread_not_found`, and she resends the full conversation in a new create request.